When only one declared tool could possibly be meant, a small naming slip needn't end a run. Claude Sonnet 5.5 now and then gets a tool name's letter case wrong (writing `bash` for `Bash`) or supplies a known parameter with a slightly altered name. The code running the tools can simply go ahead with the call if there is no ambiguity about the match. Handling such calls instead of failing on them is called tolerant tool-call handling.